**A second opinion in the middle of a migration job**

An agency built an agent that moves customers' blogs from one content system to another. Most steps are routine and a fast Claude model handles them, but now and then the agent meets a tangled site structure. The developer's workaround stops the run, pastes the transcript into a stronger model, and feeds the advice back by hand.

The advisor tool on Claude Platform is made for this pattern. It involves two roles. The executor is the faster model that does the work, and the advisor is a more capable model that the executor can consult mid-generation. What the executor gets from the advisor is a plan or a course correction. For the migration agent, the fast model stays in charge of generating, and the stronger model's guidance arrives during generation instead of through a manual detour.